To confirm that an Idira Secure Workload Access (SWA) workload reaches the Claude API through file-based Workload Identity Federation, look for two results after sending a test message. First, Claude must reply. Second, the exchange of the JWT-SVID (the identity token in spiffe-helper's file) for an Anthropic access token must appear as successful in the Claude Console. That record is on the Workload identity page, under the **Authentication events** tab.